A course publisher generates full-length study guides offline. Some run past 128K tokens, the max output of the latest models on the synchronous Messages API, so the developer splices several responses together and repairs the seams.

The Message Batches API offers a higher ceiling in beta. With this beta header, supported models can produce up to 300k output tokens:

```
output-300k-2026-03-24
```

The supported models are Claude Opus 5.5, Claude Opus 5, Claude Sonnet 5.5, Claude Sonnet 5, Claude Haiku 5.5, Claude Opus 4.8, Claude Opus 4.7, Claude Opus 4.6 and Claude Sonnet 4.6.

Claude Fable 5.2, Claude Opus 5.6 and Claude Sonnet 5.6 are not in that list, which leaves Claude Haiku 5.5 as the only listed model from the latest lineup. The developer picks a listed model, submits the guides as batch requests, and includes the beta header.